A reporting developer fetches the requesters for a dozen connectors and merges all the rows into one table. She had planned to tag each row herself so that she wouldn't lose track of which connector it concerned.

That tagging is unnecessary with the Claude API's List Connector Request Requesters endpoint. Although `GET /v1/organizations/connector_requests/{directory_connector_id}/requesters` lists one connector per call, every entry repeats `directory_connector_id`, which tells which Connector Request the entry belongs to. The value is the ID of the connector's listing in the connector directory, prefixed `mcpd_`, and matches `directory_connector.id` on Connector Requests, so she can join on it. Her loop also handles `404`, returned when no current member has asked for a connector.

A missing `anthropic-beta: ce-connectors-2026-09-16` header gives `404` too. The Connectors API is a Claude Enterprise-only beta, unavailable to Claude Platform (Claude Console) organizations and organizations with HIPAA readiness enabled.